To support Claude's reasoning before an answer, the Claude API supplies instructions of its own in the form of a system prompt. A developer reviewing what goes into a request should know that this prompt originates with the API and is separate from anything the application sent. The condition for its addition is that thinking is active.